"Subscribe to Events for a Specific Meeting" is listed as a misconception in "Retrieve Meeting Details and Subscribe to Events", a guide in the partner-built Zoom plugin for Claude. The guide explains that most Zoom event systems are account-level, not meeting-specific. A developer who expects to "Subscribe to events for meeting 123456789" actually receives events for all meetings in the account. The solution it gives is to filter events by meeting ID in the handler code.